# Exercise with solution: logging memory store lifecycle events in Python

**Task.** Write a Flask route that handles the three memory store webhooks of Claude Managed Agents (beta, Claude API and Claude Platform on AWS). A memory store holds individual memories and their versions. Install the dependency with `pip install "anthropic[webhooks]"` and set `ANTHROPIC_WEBHOOK_SIGNING_KEY`.

**Solution.** The functions `refresh_store` and `forget_store` are your own code. The first fetches the store by ID with a `GET` call, and the second removes your local record.

```python
from flask import Flask, request
import anthropic
import standardwebhooks

client = anthropic.Anthropic()
app = Flask(__name__)


@app.route("/webhook", methods=["POST"])
def webhook():
    try:
        event = client.beta.webhooks.unwrap(
            request.get_data(as_text=True),
            headers=dict(request.headers),
        )
    except standardwebhooks.WebhookVerificationError:
        return "invalid signature", 400

    if event.data.type in ("memory_store.created", "memory_store.archived"):
        refresh_store(event.data.id)
    elif event.data.type == "memory_store.deleted":
        forget_store(event.data.id)
    return "", 204
```

**Why it branches this way.** The top-level `type` of every payload is `"event"`, so the route tests `event.data.type`. It passes along `event.data.id`, the resource identifier, and not the top-level `whe_...` ID, which names the event itself.

**What each branch should expect.**

1. `memory_store.created` can name a store that you did not create yourself, because it also fires when an Anthropic-operated process clones one of your existing stores.
2. `memory_store.archived` fires when a store is archived. Archiving an already-archived store again emits nothing.
3. `memory_store.deleted` fires for any deletion, including that of an archived store. No object is left to fetch, so the branch treats the event as final.

Deletion cascades to the store's memories and memory versions, yet those never emit webhook events. Any local cleanup of them has to hang on the single `memory_store.deleted` event.